Deriving Claude API rates from the Usage and Cost Analytics API means dividing cost amounts by token counts over one shared date range, and that range has two constraints. It should begin and end on UTC midnights. It should also stop no later than the earlier of two values, one returned by `/v1/organizations/analytics/cost` and one by `/v1/organizations/analytics/usage`. The field carrying those values is `data_refreshed_at`, and the request parameter it bounds is `ending_at`. If the two endpoints have returned different values, the later one is not the limit.